**I built a local MCP server that people run with Claude Desktop. I assume I submit it to the directory through the developer portal like everything else?**

The developer portal is the wrong route for this one. A local MCP server for Claude Desktop counts as a desktop extension, and desktop extensions are submitted for directory listing through the desktop extension submission form. The developer portal handles two other kinds of submission: plugins and remote connectors. Your local server therefore goes through the form, while a remote connector or a plugin would go through the portal. The article "Submitting your plugin" describes what each route accepts.